**Full list of Claude Tag data sources in Terraform, please.**

The Anthropic Terraform provider offers eight, as four singular and plural pairs:

| Data source | Reads |
| --- | --- |
| `anthropic_beta_claude_tag_slack_channel` | One channel |
| `anthropic_beta_claude_tag_slack_channels` | The channels set up in a workspace |
| `anthropic_beta_claude_tag_slack_workspace` | One workspace |
| `anthropic_beta_claude_tag_slack_workspaces` | Your workspaces that are set up |
| `anthropic_beta_claude_tag_bundle` | One Bundle |
| `anthropic_beta_claude_tag_bundles` | Your organization's Bundles |
| `anthropic_beta_claude_tag_bundle_target` | One Bundle target |
| `anthropic_beta_claude_tag_bundle_targets` | A Bundle's targets |

A Bundle target is the attachment of a Bundle to a channel or workspace. Bundles can be read through these data sources even though no Terraform resource creates one. The underlying Claude Tag API is a beta, open to Claude Enterprise organizations only.